Reviewing a design for a pest control company's dispatch agent, a senior engineer circles two encryption layers and writes "redundant?" in the margin. The agent reaches private route-planning tools through an MCP tunnel on Claude Platform, a research preview for calling private Model Context Protocol (MCP) servers.

The layers span different endpoints and answer different threats.

**Outer mTLS** (mutual TLS), combined with IP validation, runs between Anthropic and the transport provider, Cloudflare. It protects against unauthorized clients reaching the tunnel.

**Inner TLS** runs from Anthropic's back end all the way to the proxy inside the company's network. It protects against payload inspection by the transport provider or by any other network intermediary.

So the outer layer concerns who gets to the tunnel, while the inner one concerns who can read what passes through it. A third independent layer, OAuth on each MCP server, guards tool use.